A front-end developer wants her admin dashboard to show a confirmation such as "Jane Doe was logged out" after the button is pressed. She plans a second lookup to fetch the person's name and email.

That lookup is unnecessary. A successful call to the Claude API's Sign Out User endpoint (`POST /v1/organizations/users/{user_id}/sign_out`) returns `200` with a `BetaOrganizationUser` object describing the member, as in this example:

```json
{
  "id": "user_01WxYzAbCdEfGhJkMnPqRsTu",
  "added_at": "2024-10-30T23:58:27.427722Z",
  "email": "user@example.com",
  "name": "Jane Doe",
  "role": "admin",
  "type": "user"
}
```

The dashboard can read `name` and `email` directly. The member keeps their role after being signed out and remains in the organization. The endpoint is in beta for Claude Enterprise organizations and requires the header `anthropic-beta: admin-user-sign-out-2026-10-08` on every request.